Three commands for one lookup is a habit that a chess-tutor app's developer wants to drop. To peek at production she switches her default Claude API login, runs the lookup, then switches back, and sometimes she forgets the last step.

Anthropic's `ant` CLI can run a single command under a named profile (a saved login) while the default stays where it is. There are two spellings, a flag and an environment variable:

```sh
ant --profile chess-prod models list
ANTHROPIC_PROFILE=chess-prod ant models list
```

The two differ when a stale `ANTHROPIC_API_KEY` or `ANTHROPIC_AUTH_TOKEN` is exported. Such a variable overrides every profile, except that from `ant` 2.17.0 a profile passed with `--profile` is spared. Changing the default itself is the job of `ant profile activate <name>`, which a one-off lookup doesn't need.